Models like Sonnet, which balance cost and capability, are what Anthropic's "How to prepare for AI-driven code modernization projects" suggests considering for the mechanical, high-volume work in a modernization. The condition is that the certificate, the set of requirements a change must meet to be considered correct, fully checks that work. The guide advises keeping more intelligent models for hard transformations and for the adversarial reviews that verify correctness.